"Resource not found in tenant" is the error that Azure token requests return when the Claude API audience has not been registered in the Microsoft Entra tenant. Its code tells you which endpoint answered:

| Code | Returned by |
| --- | --- |
| `AADSTS50001` | The managed identity endpoints |
| `AADSTS500011` | The Entra token endpoint |

Both point to the same gap: the tenant lacks the app registration with a service principal that represents the Claude API audience.